A memory store on Claude Platform on AWS can be written by a session's agent even when the principal is blocked from all write routes under `/v1/memory_stores`. Blocking those routes takes an AWS IAM deny on `CreateMemoryStore`, `UpdateMemoryStore`, `ArchiveMemoryStore`, and `DeleteMemoryStore`. The remaining path goes through sessions: a store attached to a session gets `read_write` access by default, which lets the agent write to it. The action that leaves this attachment possible is `aws-external-anthropic:CreateSession`.